Does every organization that builds with the Claude API sit under a larger one? No. A Claude Console organization, the kind for API work, can exist by itself. The arrangement usually differs at a company with Claude Enterprise, which normally has one more level that holds its linked organizations, whether those are Claude Console or Claude Enterprise organizations. That holding level is called the parent organization.